Exactly one tab is marked active whenever your application reports any open tabs for Claude's browser use tool (`browser_toolset_20260801`) on the Claude API. The report is a complete snapshot taken after the call, so sending only the tabs that changed is wrong, and a browser with nothing open can be reported as an empty list. The snapshot goes in the `tabs` array of a `browser_state` content block, and the marker is `"active": true`.

```json
{"type": "browser_state", "tabs": [{"tab_id": "tab-1", "title": "Documentation", "url": "https://example.com/docs", "active": true}, {"tab_id": "tab-2", "title": "Pricing", "url": "https://example.com/pricing"}]}
```